The comment on a Security posture attestation (a person's recorded statement about a security control) is the answer to a question that the claude.ai Security posture page can ask at the time of attesting. Sometimes the page requires the answer. It is stored with the attestation and can run up to 2,000 characters. The Compliance API does not expose it: an Activity Feed activity never includes the comment or indicates that one exists, and the current-results endpoint returns no comments.